Compliance API retrieval ends when content is deleted. The API cannot recover a remote session (one that ran in the cloud) after deletion, chat content that a user deleted in claude.ai, anything hard-deleted through the Compliance API itself, or content that the organization's retention policy removed. An organization that has to retain any of this material exports it while it is still present.